**Getting Claude to load a plugin skill at the right moment**

Suppose a Claude plugin includes a skill (a `SKILL.md` file of instructions under `skills/`) for filing expenses, and it should come into play when someone brings up a receipt. The author gets that by spelling out the user's circumstances, as in "File an expense report. Use when the user mentions a receipt, reimbursement, or expense, or asks to submit spending for approval." Claude bases its choice to load the skill on this text, which goes in the `description` field of the skill's frontmatter.